`tools/list` serves as the recovery call in SEP-2243, the Model Context Protocol (MCP) proposal on HTTP headers for the Streamable HTTP transport (created 2026-02-04, Final). It gives the client a tool's current `inputSchema`, which identifies the arguments to mirror into `Mcp-Param-*` headers. If a server rejects a request because required `Mcp-Param-*` headers are missing or do not match the body, the client SHOULD call `tools/list` and then retry the original request with the appropriate headers. The current MCP specification supersedes the SEP wherever the protocol changed after finalization.